# Handoff memo: running our support-bot eval

You are taking over the eval for our Claude-powered support bot. We built it with the Claude API skill's `/claude-api build-eval` workflow, and the runner is a filled-in copy of the skill's `runner-scaffold.mjs`.

**First run.** A scaffold that has never been approved stops with exit code 2. That is its harness-integrity gate, which watches the runner's files for changes, and it is normal. Run the script once with `--approve-harness` yourself. The approval belongs to a person, so the coding agent must not pass that flag for you.

**Building the report.** From the project root, use:

```bash
R="<base directory>/shared/evals/report"
B="$R/build-report.mjs"; [ -f "$B" ] || B="$R/build-report-lite.mjs"
node "$B" .claude/hillclimb/<flow>/
```

Replace `<base directory>` with the "Base directory for this skill" printed when the skill loads. Type it out and do not `cd` there, since the last argument, our flow directory, resolves against the project. The middle line prefers the full builder and drops to the lite one if the file is absent. `bun` can replace `node`.

**Which report to expect.** Almost certainly the lite one. Extracting the skill always yields `build-report-lite.mjs`, but it leaves out `build-report.mjs` and its `lib/` directory, so the full viewer is usually not there.

**What the lite report gives you.** A single static `report.html` containing a summary for each variant (version under test), a sortable table of cases, and a link to every trace file. The table's columns are the primary metric per variant, split, tags and prompt. To read a conversation, follow the trace link. Inline transcripts with rendered tool calls and attachments, scores for all metrics, side-channel columns, per-round diffs and trend charts exist only in the full viewer.